An inexpensive model and extra output room are the two needs reflected in Anthropic's Python request for moderating many user messages at once through the Claude API. Cost is addressed by using Haiku, with the ID `claude-haiku-4-5-20251001`. Batch handling is addressed by lifting the token limit to 2048, up from the 200 used in the single-message `moderate_message_with_definitions` example. The full moderation prompt, `assessment_prompt`, goes in as a single user turn.

```python
response = client.messages.create(
    model="claude-haiku-4-5-20251001",  # lower costs
    max_tokens=2048,  # increased for batches
    messages=[{"role": "user", "content": assessment_prompt}],
)
```